**Q: My Zoom integration is failing during OAuth with a four-digit error code starting with 47. I've got the Zoom plugin for Claude installed. Is that a typical OAuth error, and where in the plugin do I look it up?**

It may well be. The partner-built Zoom plugin in Anthropic's knowledge-work-plugins GitHub repository has an OAuth skill, and its token issues troubleshooting page (`skills/oauth/troubleshooting/token-issues.md`) says common Zoom OAuth error codes run from 4700 to 4741. Check whether your code falls in that range.

That page doesn't explain individual codes. For details on a specific error, it sends you to the OAuth skill's `references/oauth-errors.md` file, which it calls the complete error reference. Open that file and find your code there.